The Sheets API via ADC path is the second-choice way for the tabular-review skill, in Anthropic's corporate-legal plugin, to write a Google spreadsheet. ADC refers to gcloud's application-default credentials. The path has two prerequisites: Python's `google-api-python-client` must be available, and the user must have set up this login:

```
gcloud auth application-default login --enable-gdrive-access
```

Once both are in place, the skill's Google Sheets output spec has Claude create the spreadsheet with `sheets.spreadsheets().create()` and apply formatting with `batchUpdate`.